CI, the automated checking in the private source repository of claude-code-playground, runs two scans on every pull request. One is the pre-flight scan, the same scan that Anthropic staff run locally while preparing a new entry. The other is a secret scan, which CI runs in addition. CONTRIBUTING.md in anthropics/claude-code-playground describes this arrangement as "the same scan plus a secret scan on every pull request."